**What topics does the `slint` component in Slint AI Plugins cover?**

The Claude marketplace listing for Slint AI Plugins names five topics for the `slint` component: the Slint language, layout, compile-time gotchas, interop, and an MCP server. "Compile-time gotchas" is the listing's own phrase for pitfalls that arise at compilation. Interop refers to making code in different languages work together, and the languages that the listing names for wiring up `.slint` UI code are Rust, C++, JS and Python.

These topics belong to a component intended for writing, editing, debugging, or reviewing `.slint` UI code, as well as connecting it to those languages. The `slint` component is one of two in the plugin; the other is Slint Docs, which connects to docs.slint.dev.